`part` and `notText` are two optional fields that version 0.3.346 of the Claude Agent SDK for TypeScript added to the output of the Read tool. `part` belongs to notebook output, holds `firstCell` and `totalCells`, and is set when `cells` contains only some of the notebook. `notText` belongs to file output and states why the Edit and Write tools would refuse the file.